**The `headers` field and format rules of a file target for Claude**

The `headers` field of a target lists only the headers that your storage needs, with each name appearing once. A target is the object that tells Claude where to send or get one file under the experimental MCP extension `io.modelcontextprotocol/files`. Headers that Claude refuses include `Authorization`, `Cookie`, `Host`, `Content-Length`, `Date`, and `User-Agent`. Format rules cover the rest of the target too. Its URL leaves out `#` and percent-encodes spaces and any other characters that a URL's query can't contain. The object holds no fields beyond those that the extension defines.